**Thresholds for Match, Minor and Major in the TRES balance validation report?**

The tres-asset-balance-validation skill from the TRES Finance plugin for Claude Code grades the delta, the percentage difference between the TRES Finance amount and the DeBank amount, with three badges. Match is green (`#22c55e`) and applies when the delta is below 1%. Minor is orange (`#f59e0b`) and covers a delta of 1–10%. Major is red (`#ef4444`) and applies when the delta is above 10%. A row showing a delta of 5.33%, for instance, falls in the Minor band.